**Why do Go examples for Claude Platform on AWS write `anthropicaws` in front of the import path?**

It's an import alias that prevents a name clash. The Anthropic Go SDK's package for Claude Platform on AWS (available in beta) has the path `github.com/anthropics/anthropic-sdk-go/v2/aws`. The AWS package `github.com/aws/aws-sdk-go-v2/aws` would collide with its name if both were imported. Aliasing Anthropic's package keeps the two apart:

```go
import (
	anthropicaws "github.com/anthropics/anthropic-sdk-go/v2/aws"
	"github.com/aws/aws-sdk-go-v2/aws"
)
```

With the alias in place, you refer to Anthropic's identifiers as `anthropicaws.NewClient(ctx, cfg)` and `anthropicaws.ClientConfig`, and the plain name `aws` remains available for the AWS package.